**Will the Security posture page in claude.ai change our settings for us? I also can't find anything called "Security Center" in the sidebar.**

It won't change anything. The Security posture page, found in claude.ai under **Organization settings**, compares your organization's Claude settings with the security controls that Anthropic recommends and reports how they line up. It is purely a reporting tool, so your configuration stays exactly as it was after you open it.

The naming explains your sidebar trouble. The item to click is labeled **Security posture**, and the page it opens carries the heading **Security Center**. Both names point to the same place. The feature is available to organizations on Claude Enterprise.